**Q: Where do I get the Helm chart for Claude Managed Agents sandboxes? I was planning one release to cover both our staging and production environments.**

The chart is named `cma-sandboxes`, and every `sandboxes-v<version>` release publishes it to this OCI address:

```
oci://us-docker.pkg.dev/anthropic-public-registry/sandboxes/charts/cma-sandboxes
```

The plan for a single release needs to change, though. One Helm release holds the sandboxes of one Claude Managed Agents environment, and it lives in a namespace of its own. With separate staging and production environments, you install the chart twice: two releases, each in its own Kubernetes namespace. The chart does not create the namespace, so create it yourself before installing.